With the cursor hovering over the **HIPAA compliance** card in the Claude Console, the administrator of a call-summary product asks a developer whether there's anything to review first. The product uses several Claude features, and nobody has compared them against any list.

There is, and it should happen before the click. On Claude Platform on AWS, HIPAA readiness applies to the whole organization, and once it is enabled the configuration is permanent: an administrator can't disable it.

Before enabling it, the team checks two things: the feature eligibility table, and the list of what HIPAA readiness does not cover. Each feature that the product uses can be held up against both. Anthropic's HIPAA Implementation Guide, at trust.anthropic.com/resources, gives the requirements, the covered features and the points to confirm with the Anthropic account representative.